Building a trend chart for a spreadsheet skill used in Office Agent, a data analyst named Wei replaced every empty cost value with zero. The chart then suggested that the skill was free until mid-June 2026.

In the Claude API's Get Skill Usage response (`GET /v1/organizations/analytics/skills`, Claude Enterprise plan, `read:analytics` API key), null and "0" mean different things. Both `estimated_overage_spend` and `attributed_list_price` are null when spend reporting is not enabled for the organization. They are also null on `office_agent` product cuts dated before 2026-06-18, the Office Agent attribution data-start.

A "0" is a real value. For `estimated_overage_spend` it means no overage spend was attributed. For `attributed_list_price` it means attributable usage existed but none was attributed to this skill. Wei should plot nulls as gaps and start the `filter[]=product:office_agent` cost series on 2026-06-18.